**Can a Free plan connect Claude to other tools?**

Tomás is a student who uses Claude on the Free plan. He assumes that linking Claude to outside apps is reserved for paying customers, so he keeps pasting his notes in by hand. He also has one tool of his own that he would like Claude to reach.

His assumption is wrong. Connectors, which give Claude access to a person's tools and data, are listed in the Connectors Directory, and every Claude plan has access to that directory, Free included. On top of the directory, a Free plan can add one custom connector. Tomás can therefore use the directory and spend his single custom connector on his own tool. If he wants to see how the other plans differ, claude.com/pricing compares Claude plans and pricing.